A cache-breaker audit checks a Claude API agent loop for mid-task changes that lose the prompt cache. The checklist covers dynamic content above a breakpoint; a change to `thinking` or top-level `effort` between requests, either of which starts the cache over; setting or changing a structured-output format; switching `speed`; altering a task budget mid-task; each context-editing pass; a thinking block that the API drops, which changes the messages cache from that block onward; and a model switch mid-conversation, because caches are per-model.